**An initiator with an `id` but no email address**

A session from the Compliance API's List remote sessions endpoint (`GET /v1/compliance/apps/sessions/remote`) may show an initiator whose `email_address` is null although `id` has a value. That combination means the person has stopped being a member of any organization the key may read. The identifier is kept so the agent-owned session can still be attributed to whoever started it. The object in question is `started_by_user`, and a former member does not turn the whole object null; only the address goes missing.